**`Cannot add marketplace "<name>": its network source differs from the one declared for it in settings`**

Claude Code versions before v2.1.287 used this wording when a marketplace add was refused because its source differed from the `extraKnownMarketplaces` entry in settings. The full earlier message read:

```text
Cannot add marketplace "<name>": its network source differs from the one declared for it in settings (kind, target, or a fetch-shaping field such as headers / ref / path / sparsePaths)
```

From v2.1.287, the message says `its source doesn't match its extraKnownMarketplaces entry in user or managed settings`.